**I've sat through plenty of vendor webinars. Wasn't the Anthropic and BCI session on Claude's Financial Analysis Solution all talk, with nothing shown in action?**

No, it included live demonstrations. In the on-demand webinar that Anthropic held with British Columbia Investment Management Corporation (BCI), one part was devoted to what Anthropic calls remote terminal capabilities, billed as "Remote terminal mastery." The demonstrations showed those capabilities generating comprehensive Excel models, presentations and expanded analytical outputs. They sat alongside examples of how BCI has implemented and uses AI in its investment processes. The webinar's full title is "Transforming Financial Analysis at scale: How BCI leverages Claude's Financial Analysis solution."